**Data modeling note: what to store and what to look up for a linked customer**

A back end that manages customers under Claude Platform OAuth linked billing (beta; endpoints, parameters and behavior can change) handles two kinds of data: identifiers that it saves when a customer links, and link state that it can ask the Claude API for.

**Stored at linking time**

| Column | Example | What it identifies |
| --- | --- | --- |
| User profile ID | `uprof_01HV9Z` | The profile that the app owner created in its own organization |
| `connection_id` | `ocon_01HV9Z` | The connection, which ties the customer's Claude organization to that profile |

**Fetched when needed**

The link can end without the app's involvement, since someone in the customer's organization may unlink it. The current state comes from `GET /v1/user_profiles/{id}?oauth_app_id=<client ID>` on `api.anthropic.com`. The stored profile ID fills `{id}`, the request carries `anthropic-beta: user-profiles-search-2026-08-30`, and the caller authenticates as the app's operator service account. The answer is in `connection_status.type`.

**Rules for any fields that the app copies into its own records**

- `last_revoked_at` and `last_revoked_reason.type` describe `disconnected` profiles, so the columns should allow empty values. The first records when the last connection ended.
- The reason belongs in an open string column, not a two-value enum. `revoked_by_app_owner` means the owner's organization or back end unlinked the customer, and `revoked_by_admin` means a customer-side member with the Admin or Billing role did. These are sample reasons, and others can appear.
- A profile can have several connections to the app. `oauth_connections.data` returns them for any status, 100 at most.
- `truncated` should be kept next to a copied list. When it is set, the list might be incomplete, and a sync job shouldn't treat it as the full set.